A developer running a travel-planning assistant wants users to link an outside calendar service twenty messages into a chat, without restarting the conversation. On the Claude Messages API, the fit is adding an MCP connector server mid-conversation, which is in beta. The MCP connector lets Claude use tools hosted on an MCP server.

The request needs two beta headers. The first is always `inline-tools-2026-09-15`. The second is one of `mcp-client-2026-09-15` or `mcp-client-2026-11-21`. These two `mcp-client` values are alternatives, so the request carries exactly one of them, and the developer should confirm that their platform accepts the one chosen. In the Python SDK, both headers go in the `betas` argument of `client.beta.messages.create`:

```python
betas=["inline-tools-2026-09-15", "mcp-client-2026-09-15"]
```